A developer at a map-tile service copies a cURL example for Claude's Compliance API Activity Feed into a terminal, and it does not pick up her credential. She holds a Console Admin API key, exported under its own variable name.

Anthropic's Compliance API shell samples give each key type a separate environment variable, so an Admin API key does not overwrite a Compliance Access Key when both are provisioned:

```bash
export ANTHROPIC_COMPLIANCE_ACCESS_KEY=sk-ant-api01-...
export ANTHROPIC_ADMIN_KEY=sk-ant-admin01-...
```

The cURL examples read `$ANTHROPIC_COMPLIANCE_ACCESS_KEY`. To call the Activity Feed with a Console Admin API key, replace that reference with `$ANTHROPIC_ADMIN_KEY`. The Admin key must have been created while the Compliance API was on for the organization. The substitution does not work for chat or file endpoints, which return 403 Forbidden to an Admin key.